`interval`, `balanceFactor` and `platform` are enum fields of a TRES Finance rollup rule, which consolidates repetitive sub-transactions into one aggregated entry. `interval` takes `DAY` or `MONTH`. `balanceFactor` gives the direction: `INFLOW` is incoming (+1) and `OUTFLOW` is outgoing (-1). `platform` is uppercase, for example `ETHEREUM`, `BASE`, `SOLANA` or `BITCOIN`. The tres-rollup-rules skill of the TRES Finance plugin for Claude Code notes that in the query these values are GraphQL enums, not quoted strings.